**Our old checklist says "give new hires Workspace Developer in staging." We now call Claude through Claude Models on Google Cloud (Anthropic managed). Does that step still apply?**

Drop it. On Claude Models on Google Cloud (Anthropic managed), and equally on Claude Platform on AWS, you don't assign workspace members or workspace roles such as Workspace Developer, not even in the Claude Console. Your cloud provider's identity and access management (IAM) determines who can call the API in a workspace.

Replace the step with an IAM change. On Google Cloud that is an IAM role granted on the project, which covers every workspace in it. On AWS it is an IAM policy that names the workspace's Amazon Resource Name (ARN).